**Q: I'm brand new to this. I've just connected AI Lawyer to Claude, and I have no idea what to do first. Is there anything that helps beginners?**

The AI Lawyer plugin includes a skill for exactly this moment, called get-started. Its purpose, as the Claude marketplace listing describes it, is to set up and try AI Lawyer after connecting it. The listing names four situations in which the skill is meant to be used: the user has just connected AI Lawyer, the user asks what it can do, the user asks how to start, or a tool answers that the account has no active plan. Having just connected and wondering how to begin, you match two of the four.